**Claude keeps bouncing between our "General," "Misc," and "Help" queues. Where should I look first?**

Look at the categories themselves. Claude's ability to route tickets effectively within your system is directly proportional to how well-defined that system's categories are, and labels like those three leave little to tell them apart.

What you need is a well-defined list of user intent categories, meaning labels that describe what the customer is trying to accomplish. Such a list is crucial for accurate support ticket classification with Claude. Examples of clearer intents are "Technical issue," "Account management," and "Order-related." You can sharpen them further with subcategories, such as order status inquiries, shipping information, returns and exchanges, and order modifications under "Order-related."